# Questions and answers: continuing a conversation in the Claude Messages API

These answers concern error codes of the beta Messages API (`POST /v1/messages`).

**My paused response has no token, and I get `resumption_token_required`. What now?**
This 400 error says that, while `resumption` is enabled, only a token can continue the response. Normally you would send the token from the paused response. Without one, start a new turn or disable `resumption`.

**How do I recover from `resumption_token_unusable`?**
Also a 400, it reports that continuing from `resumption.token` was not possible. Drop the token and the blocks you appended to begin a new turn. If you are on a Thread, create a new Thread.

**Do all thread errors share one status?**
No. `thread_not_found` is a 404, whereas `thread_unsupported_request`, `thread_fingerprint_mismatch`, `thread_continue_in_flight` and `thread_already_continued` are 400s.

**Which compaction and tool codes are 400s?**
For compaction they are `compaction_nothing_to_summarize`, `compaction_incomplete_turn`, `compaction_signature_invalid`, `compaction_content_mismatch`, `compaction_tool_changes_mismatch`, `compaction_too_many_tool_references`, `compaction_block_misplaced` and `compaction_block_ambiguous`. For tools they include `tool_reference_unresolved`, `tool_name_conflict` and `available_tools_limit_exceeded`.

**What statuses do billing and spend codes use?**
They are spread across several. Status 402 has `linked_organization_spend_limit_reached` and `linked_organization_billing_unavailable`. Status 403 has `user_profile_not_billable`, `user_profile_billing_not_authorized` and `linked_billing_required`. `contract_spend_limit_reached` comes with 429.

**Are there other codes outside 400?**
Yes. Both `permission_not_held` and `organization_media_urls_disabled` are 403s, `skill_read_blocked_undecryptable` is a 409, and `request_body_too_large_after_decoding` is a 413.